**My Managed Agents session answered, but acted as if the MCP tools didn't exist. I'm using a workload authorization grant. I assumed an auth failure would stop the turn?**

A failure at connection time doesn't stop it. When a workload authorization grant (the beta `wag` credential in Claude Managed Agents) fails while the session is connecting to the MCP server, the session emits a `session.error` event and the turn carries on without that server's tools.

Find the event and read its error type:

- `mcp_authentication_failed_error` means the grant or the token was refused.
- `mcp_connection_failed_error` means the token endpoint was unavailable.

These types separate a rejection from a token endpoint that couldn't serve the request.